**Recognizing a `marketplace_` identifier**

A string such as `marketplace_01HxQ3v9KpZ2mTn8RwLc4Ys7` in a Claude Plugins API response points to a plugin marketplace, the place where Plugins live. The `marketplace_` prefix is what marks it as this kind of ID. A Claude Enterprise organization finds these values by calling List Plugin Marketplaces, where each returned marketplace object carries its identifier in the field named `id`.